**Decision guide: when a filing does not fit the model template**

Filings vary in presentation. The SEC filings reference (`references/sec-filings.md`) of the 3-statement-model skill, in the model-builder plugin of anthropics/financial-services, gives a rule for each common case met while extracting 10-K or 10-Q data.

**Is depreciation and amortization (D&A) buried inside cost of goods sold (COGS) or selling, general and administrative expense (SG&A)?** Take D&A from the cash flow statement instead.

**Is an "Other" line item material?** Look in the notes for a breakdown.

**Has the company restated figures?** Use the restated numbers and note the restatement in the assumptions.

**Does the fiscal year differ from the calendar year?** Label periods by fiscal year end, as in FYE Jan 2025.

**Is the reporting currency unclear or not USD?** Settle it before extraction using the cover page or header, the statement headers (for example "in thousands of U.S. dollars") and Note 1, Summary of Significant Accounting Policies. The model adopts the filing's currency, and the Assumptions tab records it. The checklist also asks for the scale, thousands or millions.

**Does a schedule need supporting detail?** Choose the note by subject:

- Debt: maturity schedule, interest rates, covenants.
- Property, Plant & Equipment (PP&E): gross PP&E, accumulated depreciation, useful lives.
- Revenue: segment breakdowns, geographic splits.
- Leases: operating versus finance lease obligations.

Two of these feed checklist items directly, namely extracting the debt maturity schedule from the notes and extracting D&A detail or useful life assumptions.

**Does a period contain a non-recurring or one-time item?** The checklist says to note it so that it can be normalized.